Between jobs and watching every expense, Tomasz drafts a message to Anthropic's Support team asking for a coupon toward a paid Claude subscription. He wants help with cover letters and interview practice.

That message won't get him a lower price. Anthropic offers no standard discounted pricing for its individual plans, which are Pro, Max, and Ultra, and the Support team cannot issue one-off discounts or coupons. What he can do at no cost is use the free version of Claude. Anyone in a supported location can go to claude.ai and sign up with an email address. The Free plan gives less usage per session than the Claude Pro plan, but it lets him start on those cover letters without paying.